Switching a Claude Managed Agents (beta) kickoff from a plain message to a rubric-graded outcome changes the event object and leaves the TypeScript call as it was. Either event travels inside an `events` array, in an object that follows the session ID. Below, a `user.define_outcome` sits where a `user.message` could have been (`STARTER_RUBRIC` is a string of grading criteria); a kickoff must not send the two together.

```typescript
await client.beta.sessions.events.send(session.id, {
  events: [
    {
      type: "user.define_outcome",
      description: "Write a competitor-pricing report as report.md",
      rubric: { type: "text", content: STARTER_RUBRIC },
    },
  ],
});
```

The method that serves both event types is `client.beta.sessions.events.send`.